**Q: I've been using `enum` plus `enumNames` to put friendly labels on a pick-one field in my MCP elicitation form. Is that still the way to do it?**

Switch to `TitledSingleSelectEnumSchema`. The `enumNames` property belongs to `LegacyTitledEnumSchema`, which the Model Context Protocol (MCP) schema, version 2026-07-28, says will be removed in a future version. `TitledSingleSelectEnumSchema` is the `elicitation/create` form schema for choosing one value when every option needs a display title:

```typescript
interface TitledSingleSelectEnumSchema {
  type: "string";
  title?: string;
  description?: string;
  oneOf: { const: string; title: string }[];
  default?: string;
}
```

Besides `type: "string"`, the required part is `oneOf`, an array in which each object pairs a value (`const`) with its label (`title`). The field-level `title`, `description` and `default` are optional.